**Creating a record when a Zoom meeting begins**

A freshly started meeting gets a state record marked `in_progress`, with no participants yet and with its `topic`, `host_id` and `start_time` copied from the webhook's `payload.object`. If more context is wanted, full details can optionally be fetched from the Zoom REST API, a step the example leaves commented out:

```javascript
// const fullDetails = await getMeetingDetails(meetingId, accessToken);
```

The function that builds this record on the `meeting.started` event is `handleMeetingStarted`, found in the "Meeting Details with Event Subscription" use case of the partner-built Zoom plugin in anthropics/knowledge-work-plugins.